Company 101 spans pages 6-17 in the chart list of the report template for Anthropic's initiating-coverage skill (anthropics/financial-services repository), and it calls for 6-8 charts. Eight are listed: a business model diagram as a flow chart, a horizontal company timeline, funding history as a bar chart with a valuation line, an organization chart, a product portfolio matrix, customer segmentation as a pie or tree map, a geographic revenue breakdown, and customer cohort retention.